**Membership resources in the Anthropic Rust SDK**

The Anthropic Rust SDK (anthropic-sdk-rust) groups its organization endpoints under `client.organization()`. Two of the resources there place one thing inside another: service accounts inside a workspace, and members inside an RBAC (role-based access control) group. Every method takes a params value, and awaiting the call returns the type named below.

Service accounts in a workspace are reached through `client.organization().workspaces().service_accounts()`. Its collection path is `/v1/organizations/workspaces/{workspace_id}/service_accounts`. A `POST` there comes from `add(ServiceAccountAddParams)`, which gives back a `ServiceAccountWorkspaceMember`. A `GET` there comes from `list(ServiceAccountListParams)`, which gives back `Page<ServiceAccountWorkspaceMember>`. Appending `/{service_account_id}` addresses one entry. On that longer path, `retrieve(ServiceAccountRetrieveParams)` uses `GET` and `update(ServiceAccountUpdateParams)` uses `POST`, each yielding a `ServiceAccountWorkspaceMember`, while `remove(ServiceAccountRemoveParams)` uses `DELETE` and yields `ServiceAccountRemoveResponse`.

RBAC groups have to exist before they hold members. `client.organization().rbac_groups().create(RbacGroupCreateParams)` posts to `/v1/organizations/rbac_groups` and returns an `RbacGroup`. The existing groups come from `list(RbacGroupListParams)`, a `GET` on the same path that returns `Page<RbacGroup>`.

Group membership lives one level down, in `client.organization().rbac_groups().members()`, and it has three methods where the workspace service account resource has five. `list(MemberListParams)` and `add(MemberAddParams)` send `GET` and `POST` to `/v1/organizations/rbac_groups/{rbac_group_id}/members` and return `Page<RbacGroupMember>` and `RbacGroupMember`. `remove(MemberRemoveParams)` sends `DELETE` to `/v1/organizations/rbac_groups/{rbac_group_id}/members/{user_id}` and returns `DeletedRbacGroupMember`. This resource lacks `retrieve` and `update`, both of which `client.organization().workspaces().members()` offers for workspace members.